**OSC 7501 Program Status Protocol and Claude Code**

The OSC 7501 Program Status Protocol lets a terminal that implements it show the state of each interactive Claude Code session: working, waiting on you, or done. This helps with long tasks or with several sessions running at once. Claude Code has nothing to turn on for it, but status reporting requires Claude Code v2.1.295 or later. Your terminal's documentation says whether it implements the protocol and where the status appears. Check your version in the shell:

```bash
claude --version
```